**Home directory requirement for Claude Desktop SSH remote sessions**

The SSH user's home directory on the host has to offer about 1 GB of disk space for a Claude Desktop SSH remote session, in which a remote server and the Claude Code engine run on that host. The user must be able both to write to that space and to run programs from it. A `noexec` mount doesn't work, with one exception: on a Linux host, an administrator can preinstall the programs.